To test his failure path offline, a developer at a wind farm operator wants a realistic sample of what comes back when Claude is added to a Slack channel but one of the chosen options is rejected. He had been guessing at field names.

A channel setup error from the Claude Tag API (beta, Claude Enterprise organizations only) has this form:

```json
{
  "type": "error",
  "error": {
    "type": "invalid_request_error",
    "message": "settings.model: must be a model the organization is offered",
    "details": {
      "error_code": "slack_channel_set_up_settings_refused",
      "slack_channel_id": "slch_011CZkZmRt4vNq8sHbYw2KdX"
    }
  },
  "request_id": "req_018EeWyXxfu5pfWkrYcMdjWG"
}
```

The top-level `type` is `error`, and `request_id` sits beside the `error` object. Inside it, `message` names the refused setting and the reason. The `details` object carries the code to branch on and the ID of the channel that was set up before its settings were refused.